`tool_addition` and `tool_removal` blocks are undone when you delete the messages that contain them, which is a side effect to plan for when clearing history after threshold compaction (beta, `compact_20260112` edit) on the Claude API. Messages held back for a running async tool call may be dropped once a later `compaction` block meets two conditions: it has a summary, and no call was running at it. At that point everything before the later block can go, and any such blocks among those messages stop applying.